Where does the value for `slack_workspace_id` come from when attaching a Claude Tag Bundle (a named set of access for Claude) to a Slack workspace? It is an ID such as `slws_011CZkZnWa7xPc3uJfZe5LgT`, sent in a target whose type is `slack_workspace`, and it is obtained from List Slack Workspaces. Check the reach before sending the request, since the workspace's channels, including public ones, get the Bundle too. The Claude Tag API is in beta and limited to Claude Enterprise organizations.